**Mistakes and corrections when building a Cowork plugin**

Each entry pairs an error with the rule from Anthropic's create-cowork-plugin skill (cowork-plugin-management plugin, knowledge-work-plugins repository), which guides Claude in building plugins for Claude Cowork.

**A hook script or local MCP server is given by absolute path.** Replace it with a path built on `${CLAUDE_PLUGIN_ROOT}`. The skill requires that variable for all intra-plugin path references in hooks and MCP configs and says never to hardcode absolute paths.

**A `SKILL.md` body runs long.** Keep it under 3,000 words and move detail into `references/`, an approach called progressive disclosure.

**A skill addresses the user.** Rewrite the body as directives for Claude, and make the frontmatter description third-person with specific trigger phrases.

**The manifest is missing, malformed or badly named.** The skill's manual check, used when `claude plugin validate` is unavailable, requires `.claude-plugin/plugin.json` to exist as valid JSON with at least a `name` field. That name must be kebab-case, using only lowercase letters, numbers and hyphens.

**A referenced directory is absent or holds the wrong files.** The same check expects any referenced `commands/`, `skills/`, `agents/` or `hooks/` directory to exist, with `.md` files for commands, skills and agents and `.json` for hooks. Every skill subdirectory must contain a `SKILL.md`.

**The archive is written directly to the outputs folder.** That write may fail due to permissions, so the zip is always built in `/tmp/` first and copied afterward:

```bash
cd /path/to/plugin-dir && zip -r /tmp/plugin-name.plugin . -x "*.DS_Store" && cp /tmp/plugin-name.plugin /path/to/outputs/plugin-name.plugin
```